**Q: What goes into the volunteer role descriptions Claude writes?**

In Claude Academy's volunteer management example, every role description has six parts: purpose, key responsibilities, time commitment, qualifications, training requirements and benefits. Claude writes them for the four positions at a tutoring nonprofit. Reading Tutors work one-on-one with students weekly, and Reading Buddies lead small group reading circles. Event Coordinators organize book fairs and literacy events, while Administrative Volunteers handle data entry, scheduling and communications support. The descriptions aim to be specific enough to set clear expectations while still being welcoming to diverse applicants.